The Claude Code version on a Claude apps gateway server determines which Claude Desktop settings its policies' `desktop` blocks can use. At v2.1.260 or later, `userPluginUploadsEnabled` and `userPluginMarketplacesEnabled` are supported. Reaching v2.1.281 adds `sshClientPath`, `configRecheckIntervalMinutes`, `disableBypassPermissionsMode`, and `blockReadsOutsideWorkingDirectories`, along with setting `microsoftAuthBroker` to `required` and using `continuousAccessEvaluation` in a Microsoft 365 entry of `managedMcpServers`. A server on v2.1.293 or later can also take `sshTransport`.